**Every time I picture the end of a `demand-received` run, I assume I get the same fixed five-option menu. Is the list locked?**

It isn't locked. The `demand-received` skill in Anthropic's claude-for-legal litigation-legal plugin tells Claude to close with a next-steps decision tree, a set of branches for what to do next, as defined in the `## Outputs` section of the plugin's CLAUDE.md. The five default branches are draft the X, escalate, get more facts, watch and wait, and something else.

The skill calls those defaults "a starting point, not a lock-in" and tells Claude to customize the options to what the triage of the demand letter just produced. Choosing a branch remains a human step: "The tree is the output; the lawyer picks."